**When all members get the same Claude Code managed settings**

Some organizations deliver one set of Claude Code managed settings to everyone: the organization settings, configured in claude.ai, go to each member. In the Claude Code Managed Settings API, which is in beta and limited to Claude Enterprise organizations, this arrangement is identified by the `mode` object in the configuration that `GET /v1/organizations/claude_code/managed_settings/configuration` returns. The `type` of that object is then `organization`, so the arrangement is called `organization` mode.